During a weekend hackathon, a pair building a trivia-night generator in Java tries to jump straight to running the AI. Their plan is to start a run immediately and worry about defining the assistant later.

Claude Managed Agents requires the opposite order. A session needs an agent that already exists, so creating the agent is the required first step. In the beta namespace of the Anthropic Java SDK, that looks like this:

```java
var agent = client.beta().agents().create(AgentCreateParams.builder()
    .name("Trivia Writer")
    .model(BetaManagedAgentsModel.of("claude-opus-5-6"))
    .system("You write pub trivia questions.")
    .build());
```

The agent holds the model, system prompt and tools. Only after it exists can the pair call `client.beta().sessions().create(...)`, handing over the agent with `.agent(agent.id())`. The agent is persistent, so they store its ID and reuse it. If the project reaches production, the create call belongs in setup and not in the request path.